# Worked example: joining a session and drawing the video grid with `@zoom/videosdk-react`

The Zoom plugin for Claude (`partner-built/zoom-plugin` in the GitHub repository anthropics/knowledge-work-plugins) includes a React hooks reference with a complete `VideoCall` component. It is built on `@zoom/videosdk-react`, the official React SDK for Zoom Video SDK. The code here is an excerpt of that component.

**Step 1: accept three strings and join.** `VideoCall` receives `topic`, `token` and `userName` as string props. It hands them to `useSession`, the hook that manages a session's lifecycle. The fourth argument is `undefined` because there is no session password, and the fifth is `undefined` so that the default idle timeout applies.

```tsx
const { isInSession, isLoading, isError, error } = useSession(
  topic,
  token,
  userName,
  undefined, // no password
  undefined, // default idle timeout
  {
    disableVideo: false,
    disableAudio: false,
  }
);

const participants = useSessionUsers();
```

**Step 2: return early until the call is ready.** Three checks run in order before any call interface is rendered: one for a join in progress, one for an error, and one for a user who is not in the session.

```tsx
if (isLoading) {
  return <div className="loading">Joining session...</div>;
}
if (isError) {
  return <div className="error">Error: {error?.message}</div>;
}
if (!isInSession) {
  return <div>Not in session</div>;
}
```

**Step 3: render one tile per participant.** The array from `useSessionUsers()` is mapped inside `VideoPlayerContainerComponent`, the container that must wrap all video players. Each participant gets a `div` keyed by `participant.userId`, holding the video player and the participant's `displayName`.

```tsx
<VideoPlayerContainerComponent className="video-grid">
  {participants.map(participant => (
    <div key={participant.userId} className="video-tile">
      <VideoPlayerComponent user={participant} />
      <div className="participant-name">{participant.displayName}</div>
    </div>
  ))}
</VideoPlayerContainerComponent>
```